A hospital system's privacy counsel is handed an ordinary commercial data contract from a vendor that will hold patient records. It looks tidy, but she suspects it was written for customers outside healthcare.

For protected health information (PHI) held by a HIPAA covered entity or business associate, the dpa-review skill in Anthropic's claude-for-legal privacy-legal plugin says the Data Processing Agreement (DPA) needs a Business Associate Agreement (BAA), layered with or integrated into the DPA per 45 C.F.R. § 164.504(e). It also calls for a permitted-uses clause, BAA flow-down to subcontractors, and breach notification timing aligned with HITECH: 60 days to the covered entity, 60 days for the covered entity to notify HHS, and a 500+ threshold for media notice.

The skill is blunt about the subcontractor point: "A commercial DPA without BAA flow-down for PHI is a defect."